A Claude Tag Bundle credential and an authorization value supplied by Claude can't both be counted on in one request. After the request matches a credential of any of the four API-managed types (`bearer`, `basic`, `gcp_service_account_key`, `oauth2_jwt_bearer`), Claude's own value is stripped. Putting the credential's secret in some other header doesn't prevent this. The header that Claude Tag removes is `Authorization`. These credential types are managed with the Claude Tag API, which is in beta and limited to Claude Enterprise organizations.